# Inventory: nine named Claude API tools, sorted by who executes them

Beyond the tools that developers define themselves, these nine tools on the Claude API come from Anthropic. They divide by where the code runs, and that location sets the application's duties.

**Schema from Anthropic, execution by the application**

- `memory`: scratchpad memory management
- `bash`: shell commands
- `text_editor`: file editing
- `computer`: desktop control
- `browser`: browser control

These are Anthropic-schema tools. Anthropic publishes the interface, but the application performs each operation and reports the output in a `tool_result` block.

**Execution by Anthropic**

- `web_search`
- `web_fetch`
- `code_execution`
- `tool_search`

These are server-executed tools, which run on Anthropic's side once enabled in the request. An application never builds a `tool_result` block for any of the four. Their activity appears in the response as `server_tool_use` blocks that record what ran and what it returned. When a turn uses server tools alone, Claude has already been given that output by the time the response arrives, unless the server-side loop stopped before completing, which most often means it paused.

The application therefore usually stays out of the execution loop: it turns the tool on and reads the final answer. Two main situations bring it back in. One is a paused loop, signaled by `pause_turn`. The other is a turn in which Claude calls a client tool as well.

**The third category**

User-defined tools have no fixed list of names. The developer writes both the schema and the code, runs the code, and returns `tool_result` blocks, just as for the five Anthropic-schema tools.